The Anthropic C# SDK treats per-request middleware differently from the other Anthropic SDKs. Middleware is code that intercepts requests and responses, and C# registers it on the client as handlers, for example `Handlers = [first, second]`. To add middleware for one request in C#, you set a whole new list of handlers for that request. The handlers then run in the order of that list. The other SDKs instead place the added middleware after the client's middleware.